**Listing the file reads that clearing removed**

After a session with tool-result clearing (the Claude API feature that swaps old tool outputs for placeholders), it helps to see which files the agent can no longer see. The Claude Cookbook's context engineering notebook works this out in Python by rebuilding the tool-use sequence and applying the `keep` count. The result has a limit: with several clearing events, only the final one sets the boundary, so a file cleared earlier and read again may be labeled wrongly. The helper is `show_cleared_reads`.

```python
# result is the SessionResult returned by run_research_session
show_cleared_reads(result, keep)
```